The "Share" button in the upper right corner of an open chat on claude.ai starts the process of inviting people to view a Claude chat. If the button isn't visible, click the arrow next to the chat's title and select "Share session" or "Share chat." Under People with access, enter one or more email addresses, then click "Send." Claude limits how many people one user can invite in a day. Reaching that limit brings up a message in the share dialog, and the user can try again later.